**Q: A teammate says that if I call the Figma screenshot tool from Claude Code, I only get a description of the screenshot. Is that so?**

Your teammate is right. The tool is get_screenshot, one of the tools in the Figma MCP server, which the Claude marketplace lists as the Figma connector. A note on that listing says get_screenshot is currently limited to returning a description of screenshots in Figma when it is called in Claude and Claude Code. The limit therefore applies in Claude as well as in Claude Code. The note uses the word "currently," and it links to Figma's developer terms at https://www.figma.com/legal/developer-terms/.